**`eligibility_list_id` path parameter**

`eligibility_list_id` is the only path parameter of the Claude API's beta Get Eligibility List endpoint. It is a string holding the ID of the eligibility list version to read, and it begins with `elst_`, as in `elst_011CZkZEw1jJdr7oATSiWoB2`. The value goes at the end of the route `GET /v1/user_profiles/eligibility_lists/{eligibility_list_id}`. Only platforms that Anthropic has approved for this can call the endpoint.